The `invention-intake` skill in Anthropic's ip-legal plugin (repository anthropics/claude-for-legal) gives each invention disclosure that it screens one of three bottom-line verdicts. PURSUE means scheduling a prior-art search and attorney review. INVESTIGATE means that more information is needed on a specific open item. DECLINE must come with the concrete reason stated. None of the three says that the invention is patentable.